**Advice column: "I enjoy talking to Claude. Could it run my book club's discussion bot?"**

*A reader writes:* "A friend showed me Claude and I liked the conversation. I'd love a bot that discusses novels with my club's members. What should I know before I hire a developer?"

Your question contains two different wishes. If you simply want to talk about books with Claude yourself, visit claude.ai (https://claude.ai), which is where people chat with Claude. A bot of your own is an application that a developer builds by integrating Claude through the Claude API.

The idea is a sound match. Current models such as Claude Sonnet 5.6 produce engaging responses, and those work well in applications built around rich, human-like interaction. A lively discussion of a novel is that kind of application.

Ask your developer about money early. Claude Sonnet 5.6 costs $2 per million input tokens and $10 per million output tokens at base rates. Anthropic publishes its full pricing, with batch discounts and prompt caching rates included, at platform.claude.com/docs/en/about-claude/pricing. Request an estimate drawn from that page.

Ask about longevity too, since a club can run for years. Each Claude model has a lifecycle status and a retirement commitment, and platform.claude.com/docs/en/about-claude/model-deprecations shows them for every model. Claude Sonnet 5.6 will be retired not sooner than December 21, 2027. Agree on who will watch that date and move the bot to a newer model when needed.

Should either of you get stuck, there are two places to ask. One is the Discord community at https://www.anthropic.com/discord, and the other is Anthropic's support team at https://support.claude.com/.